OAuth 2.0 On-Behalf-Of (OBO) is the delegated authentication flow of Claude's Microsoft 365 connector for work or school accounts, and Proof Key for Code Exchange (PKCE) protects against authorization code interception. The exchange has two stages. The user authenticates to obtain an access token for the connector's MCP server, and that server trades it for Microsoft Graph API access using confidential client credentials. Only the MCP server can access the OBO tokens; the user and their Claude client cannot. Access and refresh tokens are encrypted while cached by the Claude backend.